`/client-comms-log` is the skill that law school clinic students use to record client contacts in Anthropic's legal-clinic plugin (claude-for-legal repository). It does not enforce log discipline, meaning it cannot make sure that every contact gets recorded. If a student doesn't log a call, the skill has no way to know. Its documentation puts the division of responsibility this way: "Log hygiene is a clinic-culture problem; the skill just makes logging easy."